**Q: A participant skips a required clinic visit. What does the sample wording in the clinical-trial-protocol skill's FDA template have the site do first?**

Section 7.3 of that template, in the anthropics/healthcare repository, offers example text meant as a guide that authors customize. After a missed required visit, the site attempts to contact the participant and reschedule it within a time frame the author fills in. Staff also counsel the participant on why keeping the assigned visit schedule matters, and they ascertain whether the person wishes to and/or should continue in the study. The same example leaves the threshold open: someone is lost to follow-up after failing to return for `<specify number of visits>` scheduled visits and being unreachable by study site staff.